A patent-search helper fetches one filing, follows its citations, and fetches more. Some questions end after three calls and others run far longer. Its developer lowered `max_tokens` in the Messages API to rein in the long ones, but the loops kept their length.

That parameter works at a different level. `max_tokens` applies to every request on its own, and a tool loop consists of many requests, so it places no bound on the loop as a whole. With interleaved thinking, where Claude reasons about a tool result before its next call or answer, thinking can appear in any response of the loop.

The feature that addresses the entire turn is a task budget, which gives Claude a target for the turn. The developer keeps `max_tokens` as the per-request output limit and uses a task budget to steer the size of the whole search.